There are two ways to give a workspace ID to Anthropic's beta cloud clients for TypeScript: set it in the environment or pass it when constructing the client. On Claude Models on Google Cloud (Anthropic managed), the variable is `ANTHROPIC_GOOGLE_CLOUD_WORKSPACE_ID` and the client is `AnthropicGoogleCloud`. On Claude Platform on AWS, the variable is `ANTHROPIC_AWS_WORKSPACE_ID` and the client is `AnthropicAws`. The variable names differ by platform, while the constructor option has one name on both clients: `workspaceId`.